**Two skills compared: bloodwork-own-results and bloodwork-reference**

The Bloodwork plugin in the Claude marketplace includes two skills that answer different kinds of question about blood tests. They come in the plugin together with a connector named Bloodwork, which connects to mcp.bloodwork.md.

| | bloodwork-own-results | bloodwork-reference |
|---|---|---|
| Action | Reads results | Looks up tests |
| Where it looks | The person's own blood test results in Bloodwork | The Bloodwork reference |
| What it covers | The person's reports, one marker over time, and what the lab flagged high or low | What a marker measures, its published reference ranges, the tests in a panel, and the tests followed for a condition |

The dividing line is whose information is wanted. When a person asks about their own blood tests, bloodwork-own-results is the skill intended for the request. Its material is personal: the reports themselves, the history of a single marker (one measured item in a test), and the high and low flags that came from the lab.

By contrast, bloodwork-reference describes tests rather than a person's results. For a single marker it supplies an account of what is measured and the reference ranges that have been published. For groups of tests it supplies two lists: the contents of a panel, and the tests that are followed for a given condition.

Between them, the skills match what the marketplace listing says Bloodwork offers in Claude: each value compared with the lab's own range, the movement of each value over time, and a reference for any marker.